**Q: I'm writing my first eval script for an app built on Claude. Apart from "was the answer good", is anything else worth recording for each test case?**

Yes. The runner, meaning the script that sends each input through your app, can log side-channel metrics on every case. These are measurements that sit beside the output quality grade:

- output length, in words or tokens
- the number of tool calls
- whether the model refused
- whether the response hit `max_tokens`
- format adherence, if the output is structured
- cost
- latency

Each one is recorded per case, so a single input can carry a quality grade along with its own length, cost and latency. Format adherence is the conditional item, since it applies only when your app produces structured output.